Every time Kenji tests his weather-station integration in Claude Desktop on his Mac, he opens the log folder, double-clicks a file, scrolls to the bottom, closes it, and repeats. His integration is a Model Context Protocol (MCP) server, and a single terminal command replaces that routine by showing all of Claude Desktop's MCP log files, which match `mcp*.log`.

On macOS he runs this in a terminal:

```bash
tail -n 20 -F ~/Library/Logs/Claude/mcp*.log
```

A collaborator on Linux uses the same command with the Linux log folder:

```bash
tail -n 20 -F ~/.config/Claude/logs/mcp*.log
```

On Windows, the command runs in PowerShell and uses `type`:

```powershell
type "$env:AppData\Claude\logs\mcp*.log"
```

Kenji can keep the terminal beside Claude Desktop while he triggers his server's tools, and read the connection events, runtime errors, and message exchanges there without reopening files by hand.